Fatima's research assistant app is written in Python and connects to three backends: a paper index, a notes store and a calculator. At the moment only the first backend's abilities reach the conversation, and she needs a loop that gathers all of them.

Each backend is a Model Context Protocol (MCP) server with its own MCP client, the component that maintains the connection. This pseudo-code, which follows MCP Python SDK patterns, shows the aggregation:

```python
# Pseudo-code using MCP Python SDK patterns
available_tools = []
for client in app.mcp_clients():
    tools_response = await client.list_tools()
    available_tools.extend(tools_response.tools)
conversation.register_available_tools(available_tools)
```

The loop visits every client, awaits `client.list_tools()`, and appends the entries in `tools_response.tools` to one list. The last line registers the combined list with the conversation so that the language model can access every tool. Because this is pseudo-code, Fatima adapts `app` and `conversation` to her own application.